A new Azure key for Claude's customer-managed encryption keys (CMEK) is restricted to wrap and unwrap operations and tagged with your lowercase Anthropic organization ID. The `--ops` and `--tags` flags of `az keyvault key create` handle both. This software-protected RSA version works in any Azure Key Vault:

```bash
az keyvault key create \
  --vault-name <your-vault-name> \
  --name <your-key-name> \
  --kty RSA --size 3072 \
  --ops wrapKey unwrapKey \
  --tags anthropic-org-<ORGANIZATION_UUID>=true
```

Premium vaults also allow `--kty RSA-HSM --size 3072`, or the strongly recommended AES form, `--kty oct-HSM --size 256`.